**How do I give Claude Sonnet 5 a fixed thinking budget of, say, 8,000 tokens, the way older tutorials show?**

You can't with that setting. Those tutorials use manual extended thinking, where the request sets its own token budget:

```
thinking: {type: "enabled", budget_tokens: N}
```

That form was deprecated on Claude Sonnet 4.6 and removed on Claude Sonnet 5 (`claude-sonnet-5`), which launched on June 30, 2026. Sending it to Claude Sonnet 5 returned a 400 error, whatever value `N` held. Take the block out of your request. Doing so doesn't turn thinking off, because adaptive thinking was on by default on Claude Sonnet 5 from launch.